**Merge, don't overwrite, when a session changes**

An application caches a Claude Managed Agents session's settings and refreshes the cache when the stream reports a change. Replacing the cached object with the event's contents would drop every field the update left alone, since the notification lists changed fields only. Applying those fields on top of the cached copy keeps it complete. The event in question, `session.updated`, is emitted whenever an update alters one or more session fields.